Archera's connector gives Claude two things to search on a user's behalf: the user's live resource inventory and the purchasable SKU catalog. Given a specific SKU and a quantity, it can also compare the commitment offers for them. Archera is a platform for planning, buying and managing cloud commitments on AWS, Azure and Google Cloud.